Setting a project's scope too narrowly or too widely is the mistake one author avoids by exploring or brainstorming with Claude first, a step taken at the start of almost every coding session. The author reports two sides to this: Claude often turns up high-value approaches the author would have overlooked, yet at times it loses sight of the bigger picture. The habit is described in "A field guide to Claude Fable 5," published on claude.com on July 6, 2026, about working with Claude Fable 5 in Claude Code.